**Percentages aside, what actually got better for N26's staff and customers once Claude was in place?**

Anthropic's N26 customer story reports gains in three places. For staff, manual processing time and backlogs decreased significantly, which let teams focus on higher-value work. For customers, answers came faster and critical issues were resolved more quickly. For the bank's decisions, accuracy and traceability improved, and the story says this met the high standards required in the highly regulated banking sector. These results were described one year after N26 implemented Claude.